Each time a new rule makes the news, a product counsel named Mei gets asked whether it touches the company. She would like that question checked against one agreed list and not rebuilt from memory.

The cold-start interview of the privacy-legal plugin (Anthropic's claude-for-legal repository) builds that list when it maps the company's regulatory footprint. It asks which regulations actually apply, naming GDPR, CCPA/CPRA, HIPAA, FERPA and sector-specific rules as possibilities. It asks whether there are open regulator inquiries or consent decrees. It also asks where the data physically lives: US only, EU, or multi-region.

Two skills use the list of regulations. `/reg-gap-analysis` diffs each new regulation against it to see if the rule reaches the company. `/use-case-triage` uses it to spot which regimes apply to a new processing activity.